An object like `{ name: 'John Smith', email: 'john@example.com', plan_interest: 'Enterprise', demo_requested: true }` is the end product when TypeScript code asks Claude to extract contact fields from a prospect's email. Three strings and one boolean define it, and the Claude TypeScript SDK enforces that shape through structured outputs.

```typescript
const ContactInfoSchema = z.object({
  name: z.string(),
  email: z.string(),
  plan_interest: z.string(),
  demo_requested: z.boolean()
});

const response = await client.messages.parse({
  model: "claude-opus-5-6",
  max_tokens: 1024,
  messages: [{ role: "user", content: "Extract the key information from this email: " + emailText }],
  output_config: { format: zodOutputFormat(ContactInfoSchema) }
});
console.log(response.parsed_output);
```

`emailText` holds the email, and the wrapping helper is `zodOutputFormat()`.